**Q: I was poking around Claude Desktop's data folder while setting up our AWS connection and noticed something called `cli-probe`. A minute later its files were gone. Did I break something?**

Nothing broke. Claude Desktop on third-party (3P) uses `cli-probe/`, in the application-data directory, for the **Test connection** action in the in-app configuration window. While the test runs, the directory holds short-lived AWS credentials files, the same kind that a session on Amazon Bedrock or Claude Platform on AWS uses with in-app AWS sign-in. The app creates them with owner-only permissions and removes them when the test ends, which is why they disappeared. It also removes them each time the app quits.